**Support and eligibility are separate questions: the case of MCP tunnels**

A Claude Platform feature can be broadly supported and still be ineligible for particular data-handling arrangements. MCP tunnels show the difference. An MCP tunnel links a Claude Platform workspace to Model Context Protocol (MCP) servers that run inside an organization's private network, using outbound-only connections from a component called cloudflared.

Support is wide. On the Claude API, the Messages API works with MCP tunnels for all models. The status attached to that support is research preview, which means the tunnels are provided "as-is", with no uptime, support or continuity commitment, and Anthropic may modify or discontinue them at any time.

Eligibility is recorded separately, under two headings: zero data retention (ZDR) and HIPAA. MCP tunnels are marked "Not eligible" under both. The endpoint named for these statuses is `/v1/tunnels`, so it qualifies for neither one.

Two consequences follow. Where a workload has to run under zero data retention, MCP tunnels cannot be counted as covered. Where a workload needs HIPAA eligibility, using MCP tunnels leaves it uncovered as well. A tunneled request that succeeds shows only that the feature is supported.

The data-flow boundary and the subprocessor details are explained under "Security model" on the MCP tunnels on Claude Platform page. Cloudflare, which provides the outbound transport, acts as a subprocessor for the research preview. It cannot read MCP request or response payloads, but it receives connection metadata: the egress IP address of the host running cloudflared, a cloudflared host fingerprint, connection timing and byte volume, and the tunnel's `*.tunnel.anthropic.com` subdomain.